**How do I add a memory to a memory store from Rust?**

*I have a memory store ID, but I can't find the call that puts a memory in it. I'm using the Anthropic Rust SDK.*

Use the memories client nested under memory stores in the beta namespace: `client.beta().memory_stores().memories()`. Its `create` method takes a `MemoryCreateParams` value and sends `POST /v1/memory_stores/{memory_store_id}/memories`. Awaiting the call gives you a `BetaManagedAgentsMemory`.

The same client in anthropic-sdk-rust covers the other operations on the memories inside a store. It has five methods altogether: `create`, `retrieve`, `update`, `list` and `delete`.